A QA tool tests a news site whose navigation menu only unfolds when the pointer rests on a heading. The developer wrote one handler for all pointer movement and assumed that every call could name a page element.

That assumption fits only one of two members in the browser use tool on Claude Platform (`browser_toolset_20260801`). `hover` moves the pointer over something without clicking, and its `target` is a `Target`: a coordinate or a referenced element. `mouse_move` moves the pointer to a position, and its `target` must be a `CoordinateTarget`, which is a coordinate only.

For the menu, `hover` suits the job, because the heading can be addressed by an element reference of the kind `read_page` returns, such as `ref_2`. The developer's executor should handle both forms of target for `hover` and accept only coordinates for `mouse_move`. The API doesn't enforce these inputs, so validation happens in that executor.